A stop reason of `compaction` means that `pause_after_compaction` halted beta threshold compaction (`compact_20260112`, Claude Messages API) after the summary step. The response holds only the `compaction` block. The application appends `response.content` as an assistant message and sends a new request with the edit to get Claude's reply. If the block's `content` is empty, the original messages must be kept. A summary blocked by safeguards reports `refusal`, which this Python check misses.

```python
if response.stop_reason == "compaction":
    messages.append({"role": "assistant", "content": response.content})
    response = client.beta.messages.create(
        betas=["compact-2026-01-12"],
        model="claude-opus-5-6",
        max_tokens=16000,
        messages=messages,
        context_management={"edits": [{"type": "compact_20260112"}]},
    )
```